A university library chatbot has reached the halfway point: `claude-opus-5` asks to run the developer's lookup tool, the lookup finds a passage, and now it must go back in a form that can be cited.

In the Anthropic Python SDK, the tool's output becomes a list of `SearchResultBlockParam` objects, each representing text with a source and title. The code appends Claude's turn, adds a user message with a `ToolResultBlockParam` tied to the call's ID, and sends a second request. Below, `response` is the first reply, `tool_use` is its tool call block, and `messages` is the running conversation.

```python
from anthropic.types import (
    SearchResultBlockParam, TextBlockParam, ToolResultBlockParam,
)

results = [SearchResultBlockParam(
    type="search_result",
    source="kb://loans",
    title="Loan Periods",
    content=[TextBlockParam(type="text", text="Books are lent for 21 days.")],
    citations={"enabled": True},
)]

messages.append({"role": "assistant", "content": response.content})
messages.append({"role": "user", "content": [ToolResultBlockParam(
    type="tool_result", tool_use_id=tool_use.id, content=results,
)]})

final_response = client.messages.create(
    model="claude-opus-5", max_tokens=1024, messages=messages,
)
```

The retrieved passages go in the tool result's `content` parameter.